A kitchen-renovation planner chats with homeowners for hours. Its developer wants every measurement and chosen material to survive when the chat is condensed, and wonders how to control what the summary holds.

On-demand compaction on the Claude API (beta header `compact-2026-09-04`) has Claude return a summary block that stands in for earlier messages. By default the API applies its own summarization prompt. A non-blank `instructions` string, at most 16,384 characters long, takes over from that prompt completely:

```json
{
  "compaction": {
    "type": "summarize",
    "instructions": "Summarize this kitchen renovation conversation. Preserve every measurement and material agreed so far, and the user's latest open request. Do not call tools; respond with the summary text only."
  }
}
```

Because the default prompt is replaced rather than extended, his text should do two jobs: name what the summary has to retain, and tell the model not to call tools. A summarization call that ends in a tool call produces no summary.